**Q: Command to start two Claude Code sessions on the same repo without them clobbering each other's edits?**

Give each task its own worktree with the `--worktree` flag. In one terminal:

```
claude --worktree feature-auth
```

In another terminal:

```
claude --worktree fix-rate-limit
```

A worktree is a separate checkout on its own branch, which stops the sessions colliding on files. Here the first Claude Code session works on the auth feature in one checkout while the second works on the rate-limit fix in another. The project must be a Git repository, since worktrees provide the isolation. Use this for tasks that touch different files; tasks that share files should run in a single session, one after another.